The policy-diff skill in Anthropic's claude-for-legal repository has Claude check the `## Matter workspaces` heading in the regulatory-legal plugin's practice-level CLAUDE.md. A matter workspace keeps the context and outputs of one matter in its own folder. If `Enabled` is `✗`, the default for in-house users, Claude works from practice-level context and matters play no part. If workspaces are enabled but no matter is active, Claude asks which matter the work is for, and the user either says `practice-level` or runs:

```
/regulatory-legal:matter-workspace switch <slug>
```